Amazon is the party that stores and reviews retained Claude requests for end customers who don't use Enterprise Frontier Safeguards (EFS) on Amazon Bedrock. This applies when a platform, a company serving Claude to its own customers, has an end customer outside EFS and that customer's requests are retained. EFS works differently: retained prompts and responses stay in customer-controlled storage. The same Amazon handling applies after an end customer leaves EFS or loses approval.